Nadia runs several internal tool servers and wants to know which ones Claude called during a particular conversation, and with what arguments. Her script tries to read the arguments as a ready-made object and fails.

Get chat messages in the Claude Compliance API, `GET /v1/compliance/apps/chats/{claude_chat_id}/messages`, reports each tool invocation the assistant requested as a `tool_use` block in a message's `content`. The block gives the tool's `name`, an `id` such as `toolu_01AbC...` (which can be null), and `input`. The `input` is a JSON-encoded string, so she has to decode it, and it may be shortened, which `truncated` indicates.

When applicable, `integration_name` names the integration providing the tool, and `mcp_server_url` gives the base URL of the MCP server providing it. That URL holds only the scheme, host and path.